Yusuf runs very long refactoring sessions in Claude Code with Sonnet 5 on the 1M context window. He wrote down that automatic compaction, the point at which Claude Code compacts a conversation that is filling its window, came at roughly 934K tokens. After an update, a session sailed past that mark, and he wondered whether something had broken.

This was an intended change. Claude Code 2.1.247 (August 26, 2026) changed Sonnet 5's default auto-compact window to its full 1M context. Sessions on the 1M window then auto-compacted at about 967K tokens instead of about 934K.

Yusuf can update his note to about 967K. The figure concerns Sonnet 5's default and sessions on the 1M window, and `claude --version` shows whether his install is 2.1.247 or later.